**How do I see what Claude did during the cloud part of a chat?**

*One of our chats in the unified Claude experience carried on in a session in the cloud. Is that a second record I have to stitch in?*

No stitching is needed, because the Compliance API returns it as one chat for your Claude Enterprise organization. Fetch the messages and read each message's `content`. A `tool_use` block records a tool call with the tool's `name` and `input`. A `tool_result` block holds the output, and its `tool_use_id` matches it to the call. A `tool_result` block can also hold connector text kept in a file. Coverage has exceptions, which the Compliance API documents as what chat messages do not return.